SignalWire, a plugin in the Claude marketplace for building SignalWire voice, messaging, video, and AI agent applications, describes itself as coming "with production patterns and the traps to avoid." According to that listing, the plugin offers two things beyond its technical topics: patterns for SignalWire applications in production, and the pitfalls a developer should steer clear of.